To prepare people to lead the hardest Claude work and pass those skills through their organizations, Anthropic trains them as its own engineers learn and holds them to the same standard. The company says the training draws on its experience deploying Claude in the world's largest enterprises and in the professional services organizations serving them. The program that delivers it is Claude Frontier Academy.